**Q: As I understand it, root-cause-capa in Claude for Manufacturing wants even "how many times over the limit" computed in code, not just the control limits. Right?**

Yes, comparisons are included. The skill tells Claude that the control limits, the measured value and how many times over the limit that value is must all come out of the same code. They are printed in the figures block, the part of the output that holds computed numbers, and the prose quotes that block. The skill gives its reason plainly: "Computing a limit in code and then dividing by it from memory is how a correct chart gets a wrong sentence written under it."